`strictKnownMarketplaces` is the allowlist of plugin marketplace sources in Claude Code managed settings. When a machine runs under such a list, Claude Code refuses to add any source that the list doesn't match. If the allowlist covers only the official marketplace, `your-org/*` on GitHub and skills-directory plugins, this command fails:

```
/plugin marketplace add https://example.com/other-marketplace.git
```

The failure message contains `is blocked by enterprise policy` and then names the sources that are allowed.